**MCP primitives**

Primitives are the most important concept in the Model Context Protocol (MCP). They define what MCP clients and MCP servers can offer each other, specifying both the types of contextual information that can be shared with AI applications and the range of actions that can be performed. Servers can expose three core primitives: tools, which are executable functions; resources, which are data sources; and prompts, which are reusable templates.